`items` is the read-only list returned by the `anthropic_beta_bedrock_agents` data source of the Anthropic Terraform provider (public beta). Each entry describes one agent through eight read-only attributes: `id`, the agent's unique identifier; `name`, its human-readable name; and `model`, `resource_arn`, `version`, `created_at`, `updated_at` and `archived_at`. This output collects the name of every returned agent:

```hcl
data "anthropic_beta_bedrock_agents" "all" {}

output "agent_names" {
  value = data.anthropic_beta_bedrock_agents.all.items[*].name
}
```